Signed in to the account her team uses for prototypes, a developer at a podcast-advertising marketplace copies the organization identifier she sees and starts pasting it into encryption key instructions for a client.

Two things need fixing. For Enterprise Frontier Safeguards (EFS) on Claude Platform, the key setup template that a vendor sends to a customer contains the placeholder `<ORGANIZATION_UUID>`. Its value has to come from the organization that carries customers' traffic, not from the vendor's internal organization, so she first switches to the right one.

The format matters as well. The ID is the UUID shown on the Claude Console's organization settings page, at platform.claude.com/settings/organization, with the `org_` prefix left off. The placeholder occurs more than once, in the list of IDs and in the AWS key policy block, and every occurrence gets replaced before the file goes out.